**Q: Which response field shows the search count for a Claude Messages API call?**

Read `usage.server_tool_use.web_search_requests`. The `usage` object of the response reports token counts, and alongside them it holds a `server_tool_use` object with the number of web searches that the request ran:

```json
{
  "usage": {
    "input_tokens": 6039,
    "output_tokens": 931,
    "server_tool_use": {
      "web_search_requests": 1
    }
  }
}
```

Here the request ran one search. Having both figures in one object is handy for cost tracking, because the web search tool is charged in addition to tokens: $10 USD per 1,000 searches on the Claude API, plus standard token costs for search-generated content. Note that the counter is nested one level down, inside `server_tool_use`, and isn't a top-level `usage` field.